More than half of organizations, 57%, were deploying AI agents for multi-stage workflows when technical leaders in the United States were surveyed in late 2025. Included in that share were 16% that had gone further, to cross-functional processes spanning multiple teams. Both numbers come from the survey that Anthropic conducted with Material and reported in The 2026 State of AI Agents Report.